`Plugin "<name>" not found in any marketplace` is what Claude Code prints when you run `/plugin install <name>` in a session without an `@marketplace` suffix and none of your registered marketplaces has that plugin. Marketplaces are the catalogs Claude Code installs plugins from. The shell command `claude plugin install <name>` words the same failure slightly differently: `Plugin "<name>" not found in any configured marketplace`.